Someone building a greenhouse-monitoring dashboard has just registered a connection between Claude and her private sensor tools in the Claude Console. Now her local containers need to know which connection is theirs, and she cannot see any secret on screen.

For MCP tunnels on Claude Platform (research preview), both values sit in the **Connection** section of the opened tunnel. **Domain** looks like `abcd1234.tunnel.anthropic.com`. **Token** appears after she clicks the eye icon. The Docker Compose quickstart creates a working directory and exports both, shown here for macOS or Linux:

```bash
mkdir -p mcp-tunnel/{config,data}
cd mcp-tunnel
export TUNNEL_DOMAIN=YOUR_TUNNEL_DOMAIN_HERE
export TUNNEL_TOKEN='eyJ...'
```

In Windows PowerShell she would set `$env:TUNNEL_DOMAIN` and `$env:TUNNEL_TOKEN`. The domain is later written into the certificate and proxy config, and the token goes to the `cloudflared` container.